**I do the same portfolio review with Claude every quarter and end up rewriting my prompts from memory. Is there a better habit?**

Yes: keep the prompts that worked. For recurring analyses, Claude Academy's tutorial on financial analysis workflows advises saving successful prompt sequences as templates. A prompt sequence is the ordered set of prompts that carries an analysis through its phases. For the tutorial's portfolio performance review, that is a Retrieve prompt that pulls holdings data from FactSet, an Analyze prompt covering weighted returns, benchmark comparison, earnings and valuation, and a Create prompt that requests an interactive artifact as a dashboard. Once that sequence gives you a good result, save it and reuse it for the next quarterly review.